A developer at an education nonprofit is reading Anthropic's GitHub repository anthropics/k12-teacher-skills and wants to see how a planned reading lesson gets turned into structured data, including where the academic standard is stored. The `k12-lesson-plan-creation` skill handles this at Step 5 (Output) of its SKILL.md. There it tells Claude to register English language arts content in the `shared` section of `lesson.json` and to compose the `documents[]` array, whose entries pull registered content in through `from_shared`.

The first entries identify the subject and the standard:

```
shared.subject: "ELA"
shared.standard_code / shared.standard_text: the CCSS-ELA standard, verbatim
```

So `shared.subject` holds the string `"ELA"`, while `shared.standard_code` and `shared.standard_text` carry the CCSS-ELA standard word for word, without paraphrase.